A freelancer building a members' area for a climbing gym needs to store something that lets him check passwords later without saving the passwords as typed. He wants to see working Python for both halves.

The sample `AuthSystem` class, shown as Claude Code's response in Anthropic's guide "Scaling agentic coding across your organization", uses the `bcrypt` library. At registration it hashes the password and passes the hash to the database. Password reset applies the same call to the new password.

```python
password_hash = bcrypt.hashpw(password.encode('utf-8'), bcrypt.gensalt()).decode('utf-8')
```

At login, the helper `_verify_password` compares the submitted password with the stored hash:

```python
return bcrypt.checkpw(password.encode('utf-8'), password_hash.encode('utf-8'))
```

The password is encoded as UTF-8 before hashing, and the hash is decoded to a string for storage. For the check, both the password and the stored hash are encoded as UTF-8.